Someone holding the User, Admin, Owner or Primary Owner role in a Claude Enterprise organization takes their permissions straight from that built-in role, so there are no custom roles to combine for them. A member set to "Custom" whose groups carry no custom role is likewise outside the conditions for a combined view. In both cases the "⋮" menu on the member's row in Organization settings > Members lacks the "View effective role" entry, which requires the "Custom" role plus one or more group-assigned custom roles.